**Q: I heard the code-modernization plugin got a PROVEN verdict on a PHP-to-Python migration. Is that true?**

Yes, for the first slice. Anthropic's Claude Code plugin was tried on osCommerce (PHP 5, about 44,000 lines), moving it to Python and FastAPI. It produced 97 business rules, 26 of them critical, and a six-phase plan. For the first slice, the product page, 17,957 tests passed and 17,727 comparison cases against the real PHP files were identical.

The architecture review found two high-severity problems, expired specials still being shown and a page request holding a database write lock, and both were fixed. An independent verification then said PROVEN, and 14 new inputs matched the real PHP.